**`claude --teleport` and sign-in**

`claude --teleport` pulls a Claude Code cloud session, one that runs on cloud infrastructure, into your terminal. It works only with claude.ai subscription authentication. When the CLI is signed in with an API key or a Console account, switch accounts from your shell and choose claude.ai at the sign-in step:

```bash
claude auth login
```

People who sign in to claude.ai through an organization have one more thing to check: an Owner can tell them whether cloud sessions are turned on.